**`BetaCurrency` and `BetaMonetaryAmount`**

`BetaCurrency` is a type in the Claude API's Beta reference, and it has exactly one value:

```
BetaCurrency = "USD"
```

No other currency is listed for it. `BetaMonetaryAmount` is a separate type on the same Beta page. It is an object rather than a fixed string, and the Claude API documentation describes it as "A monetary amount in a specific currency."